Contract to ledger extraction is a Claude Academy use case written for finance teams working in Claude Cowork. In it, Claude reads executed contracts, pulls out the fields needed under ASC 606 (the revenue recognition accounting standard), and enters them in a rev-rec intake sheet, where "rev-rec" is short for revenue recognition. Claude also flags exceptions, so unusual deals are caught before they reach the general ledger (GL).